Hostname problems can stop the Claude API from delivering OpenTelemetry spans to your endpoint, and the error text helps separate them. When the DNS lookup fails, as happens if the DNS server for that name answers with an error, expect "Temporary DNS failure". When the name is nonexistent, or it leads to no public IP address, the destination's error is "Invalid address".